Diego, a freelance web developer, is logged in to Claude Code with his Claude Max plan, yet his scripted runs are not using that plan. Months ago he exported a key in his shell profile for a side project and forgot about it.

That key is the cause. When `ANTHROPIC_API_KEY` is set, Claude Code sends it as the `X-Api-Key` header and uses it instead of a Claude Pro, Max, Ultra, Team, or Enterprise subscription, even for a logged-in user. In non-interactive mode (`-p`), which Diego's scripts use, the key is always used when present. Interactive mode prompts once for approval before the key overrides the subscription.

To go back to his subscription, Diego clears the variable before launching:

```bash
unset ANTHROPIC_API_KEY
claude
```

He also deletes the `export` line from his profile, since that line sets the key for every session.